**Decision Guide: Which Salesforce Development Skill Fits the Task**

The Salesforce Development plugin for Claude Code bundles skills, each aimed at one kind of Salesforce work. Its primary agent, `salesforce-dev`, activates automatically in projects where `sfdx-project.json` is present. It routes a request through skills first, then the SF CLI, and uses the direct API only as a last resort.

| Task | Skill |
|---|---|
| Write, refactor or review an Apex class | `platform-apex-generate` |
| Run a `.apex` file or pasted snippet | `platform-apex-anonymous-run` |
| Troubleshoot a debug log | `platform-apex-logs-debug` |
| Build a Salesforce Flow | `automation-flow-generate` |
| Start a new DX project | `dx-project-create` |
| Operate on orgs | `dx-org-manage` |

**Among the Apex skills,** choose by stage. `platform-apex-generate` is the primary authoring skill. `platform-apex-anonymous-run` executes anonymous Apex against the connected org, captures the debug log and surfaces errors. `platform-apex-logs-debug` analyzes logs with 100-point scoring and applies when a user hits governor limits or reads stack traces.

**For automation,** `automation-flow-generate` produces Flows with the MCP tool `execute_metadata_action`. The types include Screen, Autolaunched and Record-Triggered (before/after-save).

**Between the two DX skills,** the dividing line is project versus org. `dx-project-create` scaffolds from a standard, empty, analytics, agent or React/Angular UI-bundle template and handles end-to-end setup, connecting an org along the way. `dx-org-manage` executes org operations: it can create, list, display, resume or delete scratch orgs, take org snapshots, and open an org in the browser.